The status page that Tomás had Claude Code publish shows a broken logo and an empty table. The logo sits on his company's server, and the table calls his team's API with `fetch`.

Both failures come from the Content Security Policy (CSP) on Claude Code artifacts, the live web pages Claude Code publishes to claude.ai. The CSP blocks scripts from any host other than six allowed CDNs (cdnjs, Tailwind, jQuery, unpkg, Plotly, and selected jsDelivr paths). An image from your own server fails, and so does a `fetch`, XHR, or WebSocket call to your own API.

For fresh data, Tomás can have the page pull it through MCP connectors. Connector calls from an artifact go through claude.ai, which makes the network call itself. If his page is really an internal tool that needs a backend, he should deploy it on his own infrastructure instead.